Maintenance on an AI security server is easier when no Inference hooks traffic arrives and the configuration is still reachable. A Claude Enterprise organization can get both, allowing about a minute for every check to stop; any request already under way completes with the previous setting in force. The settings page for Inference hooks is not locked in the meantime. The switch that gives this pause is **Enforce verdicts**, set to off.